**Why the override key in local settings has no effect**

Adding `allowModsToOverrideDenyRules` to personal, project or local settings in Claude Code, or supplying it through `--settings`, changes nothing, because none of those places is looked at for this key. Managed policy is the sole input, fetched with `$.settings.read({ source: "policy" })`. Should that policy be unreadable, every rule keeps holding over the person's plugins. The component doing this read is sec-default, the built-in security mod for organizations.